A private channel is where Claude Tag users should ask Claude about work that is only for a specific group. The request goes in the private channel belonging to that group, just as it would if you were asking a person. Private channels are the right choice for group-only work, but not for work the wider team could use.